**Cheat sheet: legal and illegal ranges for Claude usage and cost requests**

The same date rules govern `GET /v1/organizations/analytics/usage` and `GET /v1/organizations/analytics/cost` in the beta Usage and Cost Analytics API. `starting_at` is inclusive, `ending_at` is exclusive, and both are RFC 3339 timestamps carrying a UTC offset. `time_bucket_width` optionally splits results into `1m`, `1h`, or `1d` buckets.

| `starting_at` | `ending_at` | Bucket | Verdict |
|---|---|---|---|
| `2026-09-01T00:00:00Z` | `2026-10-01T00:00:00Z` | none | Allowed; covers all of September |
| `2026-08-01T00:00:00Z` | `2026-10-01T00:00:00Z` | none | Too long; 31 days is the ceiling |
| `2025-12-15T00:00:00Z` | `2026-01-10T00:00:00Z` | none | Too early; data starts January 1, 2026 |
| `2026-09-01T00:00:00Z` | omitted | none | Allowed; ends 31 days later or now, whichever is sooner |
| `2026-09-01T00:00:00Z` | omitted | `1d` | Not allowed; any bucket width requires `ending_at` |
| `2026-09-01T00:00:00Z` | `2026-09-03T00:00:00Z` | `1m` | Too long; minute buckets allow 24 hours |
| `2026-09-01T10:43:00Z` | `2026-09-01T15:43:00Z` | `1h` | Allowed; served as 10:00 to 15:00 UTC |

Three notes complete the table.

First, every "allowed" verdict assumes the start is still within the last 456 days on the day of the call. That rolling window applies together with the January 1, 2026 floor.

Second, the last row shows rounding. Both ends move down to a UTC bucket boundary, or to the hour when no bucket width is given, so the final 43 minutes requested there aren't covered.

Third, grouping by claude.ai project or project tag follows its own limits on range, time bucket, and `ending_at`, which this table doesn't describe.